The learner workbook of the AI Fluency for pK-12 Train the Trainer course, the asset a trainer passes to the people they train, is available for download in two formats. One is an HTML file and the other is a PDF. The buttons for both sit at the bottom of the workbook on its Claude Academy page.